**Turning off next-prompt suggestions in VS Code**

Someone who doesn't want the Claude Code chat panel in VS Code to propose a follow-up prompt in gray italic text can switch the behavior off. The change takes effect in new and reopened sessions. Suggestions are enabled out of the box, so turning them off takes one step: search VS Code's settings for `claudeCode.promptSuggestions` and clear its checkbox. That option is available on Claude Code v2.1.326 and later.